**Q: What exactly does the JSON look like to pre-register a GitHub Enterprise Server marketplace in Claude Code managed settings?**

Under `extraKnownMarketplaces`, use the marketplace name as the key and give it a `source` object with the `git` source type and a full URL. This entry registers a marketplace called `internal-tools`:

```json
{
  "extraKnownMarketplaces": {
    "internal-tools": {
      "source": {
        "source": "git",
        "url": "https://github.example.com/platform/claude-plugins.git"
      }
    }
  }
}
```

Note the nesting: the outer `source` is an object, and the inner `source` holds the type, `"git"`. Swap in your own GitHub Enterprise Server (GHES) hostname and repository path. The URL must be complete because `owner/repo` shorthand resolves to github.com, and HTTPS is preferable because SSH clones fail where the GHES host key isn't already trusted. GHES support in Claude Code is for Team and Enterprise plans.